Not every refused attempt on the IAM roles of an Enterprise Frontier Safeguards (EFS) bucket signals a fault, since some tries are meant to be denied. The same process reads how the Amazon S3 bucket is configured. It also creates one small test object under `verify/` or `safeguards-data/verify/`, reads it back and removes it. For transcripts, an object is written and then deleted under `transcripts/test-setup/`. This activity comes from "Test setup" and from the checks that follow it later.